**Claude Haiku 5.5 seems to ignore my tool's late result. Why?**

*I put the finished job's `tool_result` first and the user's new question right after it, in one message. Haiku answers the question and skips the result.*

Claude Haiku 5.5 disregards a late result more often when the user's text shares the message. A late result, in async tools on the Claude Messages API, is the `tool_result` block you send for a call that you earlier answered with `status: "running"`. Combining it with user text is the general pattern after Claude ends its turn, but on Claude Haiku 5.5 you should split them. Send the ready result in a request of its own, wait for Claude's response, and then send the user's text.